**How to Use the Stripe Plugin While Building a Payment Flow**

The Stripe plugin, found in the Claude plugin marketplace on claude.com, links Claude to Stripe's MCP server so that payment integrations can be developed with AI assistance. Its listing describes three ways to use it: one kind of question and two commands.

**Ask about best practices.** While implementing a payment flow, ask Claude about Stripe best practices. According to the plugin's listing, Claude will then guide you using Stripe's recommended CheckoutSessions API and modern payment methods.

**Look up test cards.** When you need card numbers for testing, enter this command:

```
/test-cards
```

It gives quick access to test card numbers for different scenarios, such as declined payments, 3D Secure or fraud testing.

**Get an error explained.** When Stripe returns an error, type the command below and follow it with the Stripe error code or the error message. The angle brackets mark the place for your own text.

```
/explain-error <Stripe error code or message>
```

The reply has three parts: an explanation in plain English, the common causes of the error, and remediation code, meaning code for fixing the problem. Either the error code or the message text can serve as the input.